**Design note: why "attach a screenshot to every result" was dropped**

*Proposal.* For an agent on `claude-sonnet-5-6` using the Claude API's browser use tool (`browser_toolset_20260801`), have the executor (our browser-driving code) add a fresh screenshot to the result of each member call, so the model always sees the page.

*Objection 1: four members forbid it.* A successful `new_tab`, `switch_tab`, `close_tab` or `list_tabs` result consists of exactly one `browser_state` block, the structure describing open tabs. The API renders what Claude reads from that block, and an added image or text makes the request invalid. For `new_tab` the block must also hold exactly one `tab_opened` entry matching the active tab.

*Objection 2: images accumulate.* Screenshots and `zoom` images in earlier results all count toward the request's total. Past 20 images, a stricter per-image limit applies, and an image above it triggers `invalid_request_error`. An image on every result would reach that threshold quickly.

*Objection 3: nothing is scaled for us.* Toolset images are never downscaled by the API. Each capture has to be resized by the executor to fit the model's image size limits, or the request fails.

*Decision.* Images are returned for calls that produce them, already resized. On other successful member results, tab changes travel in a `browser_state` block next to a short text block. That block is limited to one per result, is left off error results, and isn't attached to results of tools outside the toolset. Member results are built only from `text`, `image` and `browser_state`, the three types they accept.